Priya builds a tutoring app that streams Claude's answers to students as they are written. She wants to log, for every answer, how much of the billed output was the model reasoning before it replied, but her logging code inspects the early stream events and never finds that number.

The Messages API reports this figure in the response field `usage.output_tokens_details.thinking_tokens`, which tells how many of the billed output tokens were thinking tokens. Timing explains her empty logs: when a response is streamed, the breakdown arrives only on the final `message_delta` event, so earlier events do not carry it.

To fix it, Priya moves her logging to the end of the stream. Her code waits for the last `message_delta` event, reads `usage.output_tokens_details.thinking_tokens` there, and stores the count alongside the record for that answer.